Having just saved a key for her podcast analytics API, Yuki wants proof that it works. She can't view the value again, and she half expects to find it by listing the session's variables.

She stored it as a network secret on an Anthropic-hosted Claude Code cloud environment, so the key stays outside the session's VM and Anthropic's agent proxy adds it on the way out. The test is to make a real call. Yuki starts a cloud session in that environment and asks Claude to call the API, for example with `curl`, at a host she listed on the secret.

If the setup is right, the API replies as though the key had been in the request. The key won't appear among the session's environment variables, which is the expected result.